Before building an invitation workflow on the Admin API for a Claude Enterprise (claude.ai) organization, find out how its users get their accounts. Creating invites with `POST /v1/organizations/invites` is ruled out wherever the identity provider adds users on its own. The restriction covers both kinds of automatic provisioning, namely JIT and SCIM.